**A teammate may have archived our federation rule. Wouldn't Anthropic's token exchange give a 404 in that case? I'm seeing a 401, so I assumed the rule is fine.**

The 401 doesn't clear the rule. In Workload Identity Federation, `POST /v1/oauth/token` answers with one `401` `authentication_error` for three situations: the `federation_rule_id` does not exist, the rule is archived, or your JWT is not authorized for it. A single error covers all three to prevent enumeration.

Check the Claude Console to confirm that the `fdrl_...` ID you send is correct and that the rule has not been archived. The Console's authentication history offers another clue. When you got a 401 and no entry matches the attempt, the usual meaning is that Anthropic did not recognize the `federation_rule_id`.